# Worked example: what Claude receives from four Bash commands in Claude Code

Claude Code limits how much command output reaches Claude inline, meaning directly in the tool result. The limit depends on whether the result counts as valid or as a failure. These four commands, run in a local session with default limits, show the difference.

**A build exits 0 and prints 80,000 characters.** Exit code 0 makes the result valid. Valid output is inline up to roughly 30,000 characters, and this exceeds that. Claude gets the path of a file saved to the session directory, plus a preview of up to 2,000 characters (the preview size for a local session). It can read or search the file for the rest. The saved file is truncated past 64 MiB.

**A test run exits 1 and prints 40,000 characters.** This is a failure, where the inline limit is roughly 10,000 characters. Claude gets a head-and-tail excerpt of that size and no file path.

**`git diff` exits 1.** In the Bash tool, exit code 1 can count as valid for a short list of commands: `grep`, `rg`, `egrep`, `fgrep`, `git grep`, `find`, `diff`, `git diff`, `test`, and `[`. Because `git diff` is listed, its output can be handled under the valid-result limit. The test runner above is not listed, so its exit code 1 was a failure.

**A looping script prints without end.** Claude Code stops a command once its output passes 5 GB.